**Turning off Microsoft 365 access for the whole organization**

A consultancy on a Claude Team plan has decided to pause Claude's access to Outlook, SharePoint, OneDrive, and Teams. Beatriz, who administers the Claude organization, was about to message each consultant and ask them to stop using it.

One action covers everyone. In a Team or Enterprise organization, the Microsoft 365 connector can be removed for all members:

1. Go to **Organization settings > Connectors**.
2. Open the menu in the **Microsoft 365** row.
3. Select the option that removes it. The wording varies, such as **Remove from your team** or **Remove from your organization**.
4. Confirm.

If the consultancy wants the connector back later, Beatriz adds it for the organization again. She then checks the tool limits, which are the **Always allow**, **Always ask**, or **Blocked** settings chosen for each tool.